**Named actions or a wildcard? Two ways to scope a role to one workspace**

Custom IAM policies on Claude Platform on AWS can point `Resource` at a single workspace ARN. The `Action` field then decides how much the role does there.

*Option A names five actions.* It suits a principal that only runs synchronous inference against a production workspace:

```json
{
  "Version": "2012-10-17",
  "Statement": [
    {
      "Effect": "Allow",
      "Action": [
        "aws-external-anthropic:CreateInference",
        "aws-external-anthropic:CountTokens",
        "aws-external-anthropic:GetModel",
        "aws-external-anthropic:ListModels",
        "aws-external-anthropic:GetWorkspace"
      ],
      "Resource": "arn:aws:aws-external-anthropic:us-west-2:123456789012:workspace/wrkspc_01AbCdEf23GhIj"
    }
  ]
}
```

*Option B uses the wildcard.* It suits per-customer isolation, where the role works broadly but in one workspace only. The statement becomes:

```json
{
  "Effect": "Allow",
  "Action": "aws-external-anthropic:*",
  "Resource": "arn:aws:aws-external-anthropic:us-west-2:123456789012:workspace/wrkspc_01AbCdEf23GhIj"
}
```

Option B has limits beyond the workspace boundary. The ARN filters out the encryption key actions and the account-scoped telemetry destination actions. The role can nevertheless attach an already-registered encryption key to its own workspace with `UpdateWorkspace`, an action that option A does not list. Given a telemetry destination's ID, an option B role can also add its workspace to that destination or remove it.

The authentication method affects both options equally. With AWS SigV4 signing alone, one statement is complete. A role that authenticates with an API key needs this second statement under either option:

```json
{
  "Effect": "Allow",
  "Action": "aws-external-anthropic:CallWithBearerToken",
  "Resource": "*"
}
```

Choose A when the role's whole job is `POST /v1/messages` with token counting and model lookup. Choose B when it also handles the workspace's other resources.